# Two Directions of DPA Review in Anthropic's privacy-legal Plugin

Anthropic's GitHub repository anthropics/claude-for-legal contains the privacy-legal plugin, also called the Privacy Counsel Plugin. One of its skills, dpa-review, checks a Data Processing Agreement (DPA) against the team's own DPA playbook, a record of the positions the team takes in such agreements. The skill detects whether the user's organization is acting as processor or controller and applies the matching half of that playbook.

The distinction matters because, in the skill's account, DPAs come in two flavors and the review is nearly opposite for each. An organization that receives a customer's DPA is defending its operational flexibility. An organization that sends a DPA to a vendor is protecting its own data and its customers' data. A single playbook serves both reviews, read from opposite rows.

For that reason the skill tells Claude to settle the direction before anything else. When a customer is sending its DPA, the organization is the processor, and the relevant table is "When we are the processor". When the organization is sending a DPA to a vendor, or reviewing the vendor's own, it is the controller, and the table is "When we are the controller". An unclear case calls for a question to the user, since, as the skill puts it, "Getting this wrong inverts every recommendation."

A second assumption frames the review: the jurisdictional scope specified in the user's configuration. Privacy rules, response deadlines and lawful bases vary materially between GDPR, state consumer privacy laws and sectoral law. The skill warns that its review may not apply as written if the controller, the processor or the data subjects are in a jurisdiction other than the configured one.